**Allowing only chosen MCP tools**

Without extra configuration, an agent can use every tool its Model Context Protocol (MCP) server exposes. Restricting it to a chosen few takes two changes to the `mcp_toolset` entry in Claude Managed Agents (beta). Each wanted tool is named in `configs` with `enabled` set to `true`, and the rest are turned off by setting `default_config.enabled` to `false`.

```json
{
  "type": "mcp_toolset",
  "mcp_server_name": "github",
  "default_config": { "enabled": false },
  "configs": [
    { "name": "get_issue", "enabled": true },
    { "name": "list_issues", "enabled": true },
    { "name": "add_issue_comment", "enabled": true }
  ]
}
```